A strict tool call can stream differently from other tool calls on the Claude Messages API. Its input might arrive all at once at the end of the call. The `tool_use` block can also remain open, meaning that no `content_block_stop` event is sent for it, and no other block comes after an open block. Run tool calls only when the stop reason is `tool_use`.